**We're building an agent that delegates to other agents in Claude Managed Agents. Can the main one be pinned to US inference while its helpers stay global or unpinned?**

That mix isn't allowed. In Claude Managed Agents (beta), the `multiagent` field lets an agent hand work to other agents, and its `subagents` and `workflows` settings each contain a `predefined_agents` list. The geo rule covers the main agent together with every agent in both lists.

You have two valid arrangements. Either all of them pin an identical `inference_geo` in their `model` objects (all `"us"` or all `"global"`), or none of them has a pin. A main agent pinned to `"us"` therefore needs each listed helper pinned to `"us"` too.